Trace citations from the analyzer, the subagent that proposes changes when hill-climbing a Claude-powered app on an eval, quote the relevant lines verbatim and append the trace file path, in which `<vN>` is the variant, `<case_id>` the case and `<k>` the rep:

```
<vN>/traces/<case_id>_rep<k>.json
```

If the full viewer built `report.html`, the citation also carries a deep link that lets the user open that exact rep with one click:

```
report.html#tab=transcript&ex=<case_id>&cmp=<vN>&rrep=<k>
```